**Q: I've run support teams for years and I'm picky about what "confident" means. Where does the customer-research skill draw the line between High and Medium?**

In the customer-research skill of Anthropic's customer-support plugin, High Confidence describes an answer that official documentation or an authoritative source confirms, that multiple sources corroborate, and that is current, meaning verified within a reasonable timeframe. Medium Confidence covers an answer found in informal places such as chat or email but not in official docs, an answer resting on a single uncorroborated source, or information that may be slightly outdated but is likely still valid. A Medium answer comes with a recommendation to confirm, modeled as "Based on [source], this appears to be the case, but I'd recommend confirming with [team/person]."